`_state.json.harness_paths` is one of three inputs to the sha that `runner-scaffold.mjs`, the Claude API skill's eval runner template, records when the user runs it with `--approve-harness`. The other two are the runner file itself and any lockfile that sits beside the runner or in the directory from which it is run. Coverage ends there: `node_modules/` is outside the sha, and so is any other file that `harness_paths` does not list.